**Q: I'm new to equity research. What is supposed to come first in an earnings update written with Anthropic's earnings-analysis skill?**

The beat or miss comes first, meaning whether the company's results came in above or below estimates. The `earnings-analysis` skill in `anthropics/financial-services` gives Claude three instructions on this point. It should lead with whether the company beat or missed. It should quantify the variance, and the skill's illustrative wording is "Revenue beat by $120M or 3%", which states the gap both in dollars and as a percentage. It should also explain why results differed from expectations, so a number with no reason behind it does not meet the requirement.